A reviewer at a travel company is preparing to read conversations from the firm's internal itinerary-planning assistant. Before launch, she asks the developer what could cause a request to leave no readable record in the company's bucket, and whether a gap could be filled in later.

With Enterprise Frontier Safeguards (EFS), in beta on Claude Platform on AWS, one cause is the Compliance API being off. Requests sent while it's off might not have a Transcript, one of the records that Anthropic sends to your bucket for your team to read. Turning the Compliance API on afterward might not produce the missing Transcripts.

The developer should confirm that it's on before sending any requests to the workspace, and keep it on. The **Compliance API** toggle is on the Compliance page in the Claude Console. During EFS setup, he opens that page in another tab, because the Data retention page holds settings that aren't saved until the last step.